Priya runs people operations at a mid-sized logistics firm, and she would rather ask for staff information in an ordinary sentence than click through HR screens every time a manager sends her a question. She already works with Claude and wonders whether it can reach her company's HR system.

The Claude Marketplace lists a connector for this, named Zoho People. It is an MCP connector, also called the Zoho People MCP Server, which links an AI assistant to Zoho People. The listing describes it this way: "Zoho People MCP Server lets AI assistants access and manage employee and HR data using natural language."

Both verbs matter to Priya, because the connector covers managing employee and HR data as well as accessing it. To begin, she opens the Zoho People listing on the Claude Marketplace and selects Add to Claude, which opens in a new tab.